`web_search is turned off` is an example of the phrase that ends a `400` error in self-hosted Claude Managed Agents when an agent uses a web tool that the server has disabled. You can turn on web tools on the server, or disable the tool in the agent by adding this setting to the agent's entry for it:

```json
"enabled": false
```

A different ending points to a different cause. When the message names a domain that isn't allowed or a maximum content size, edit the agent so that it respects the server's limits on what agents can read.